Priya, a tech lead at a tutoring company, is reviewing advice her team got while planning a mobile video feature. Before trusting it, she wants to know which release of Zoom's kit that advice was written against.

The partner-built Zoom plugin for Claude, kept in the GitHub repository anthropics/knowledge-work-plugins, answers this in its Android Video SDK versioning reference. Under "Package evidence" the reference names the SDK package it is based on, `zoom-video-sdk-android-2.5.0.zip`, and records that package's internal version as `v2.5.0 (37500)`.

Priya can compare both values with the package her team downloaded. The comparison matters because the same reference says to expect methods to be added and renamed across releases. If her team's file name or internal version differs from 2.5.0 and 37500, the plugin's Android notes describe a different release than theirs.